**Can I tell who created or archived a federation issuer?**

*Somebody on our team changed an issuer and nobody remembers doing it. Does the Claude API's issuer list say anything about who touched what and when?*

The example response of the beta List Federation Issuers endpoint, `GET /v1/organizations/federation_issuers`, shows three pairs of audit fields on the issuer, each a timestamp plus an actor ID:

- `created_at` and `created_by_actor_id`
- `updated_at` and `updated_by_actor_id`
- `archived_at` and `archived_by_actor_id`

For a change, look at the `updated_` pair. If you're tracing an archived issuer, add `include_archived=true` to the query, since archived issuers are excluded by default. The request requires an OAuth access token with the `org:admin` scope, and Admin API keys are not accepted.